`ZOOM_WEBHOOK_SECRET` is the `.env` variable that the webhooks skill of the Zoom plugin marks as required. The Zoom plugin is a partner-built Claude plugin in the anthropics/knowledge-work-plugins repository that helps plan, build and debug Zoom integrations. In the skill's table of standard environment variables, this key is the only one listed as "Yes" under Required, and its stated use is HMAC signature verification for webhook payloads.